The organization developer role on Claude Platform gives read-only access to MCP tunnels in the Claude Console. A member with this role can view tunnels there and cannot change them. Managing tunnels in the Console requires the admin organization role. Both are organization roles, held at the level of the whole organization, even though each tunnel is created in one workspace.